An engineering manager, Sofia, learns that one of her developers is leaving for another employer. That developer is a maintainer in the Model Context Protocol (MCP) project, and Sofia starts drafting a note to name a colleague as the company's replacement.

The note rests on a misunderstanding. Membership in MCP's technical governance process is for individuals, not for companies. No seats are reserved for any specific company, and membership is tied to the person and not to the business that employs them. The role was never the company's to fill, and it remains associated with the departing developer.

If the colleague wants such a role, the advancement process is defined in MCP's Contributor Ladder, the canonical description of each role. One expectation applies to all maintainers: a strong bias towards MCP's design philosophy.